Customer-owned storage in Enterprise Frontier Safeguards (EFS, beta) involves two separate things. One is the actual bucket, such as an Amazon S3 bucket, that you create in your cloud account to hold a workspace's Sealed Safety Data. The other is the record that Anthropic keeps of that bucket. The Admin API calls the record an External Storage, so the name refers to Anthropic's record and never to the bucket.